**`"bedrock"` and `"mantle"` in Claude Code's `allowedProviders`**

`"bedrock"` is the `allowedProviders` value for Amazon Bedrock. Listed by itself in `managed-settings.json`, it makes Bedrock the only API provider Claude Code may use on that managed machine:

```json
{
  "allowedProviders": ["bedrock"]
}
```

An organization that also enables the Mantle endpoint must list `"mantle"` as well. For some endpoints, an endpoint variable has to be set in a managed `env` block too. The key requires Claude Code v2.1.285 or later.